Ingrid administers an Authorization Server that Model Context Protocol (MCP) clients register with. Her current rule is simple: any app that says it can handle long-lived credentials gets them. A colleague asks what stops an app from lying.

MCP SEP-2207 (OIDC-Flavored Refresh Token Guidance, created 2026-02-04, Final) raises exactly this concern. Client metadata is self-reported, so a malicious actor could register a client claiming `refresh_token` grant support in order to obtain long-lived tokens.

Authorization Servers MAY therefore use a risk-based assessment step to apply additional restrictions, rather than relying solely on metadata claims when deciding whether to issue refresh tokens. The SEP's examples are domain allowlists, reputation checks and verification requirements. These are optional, and Ingrid may decline a request, since clients MUST NOT assume that advertising support guarantees a refresh token. The current MCP specification remains authoritative over the finalized SEP.